`web_fetch` is disabled in the CopilotKit finance assistant quickstart of anthropics/claude-quickstarts. The README gives two reasons: fetching arbitrary URLs is "the classic path for injected instructions to reach the model", and the tool has no domain allowlist. The `web_search` tool is left on so that the agent can look up current rates and limits.